**Onboarding memo: what you are inheriting with an MCP tunnel**

Welcome. Part of the system you now maintain is an MCP tunnel on Claude Platform, a link that lets Claude call private Model Context Protocol (MCP) servers inside our network. Before touching it, learn where the feature stands.

*Who can call it.* On the Claude API there are two entry points: the Messages API and Claude Managed Agents. Each supports all models, and each is in research preview.

*How mature it is.* You will not find a model or API combination with a different status. Research preview applies across the board. In practice, tunnels come as-is, without an uptime, support or continuity commitment, and the transport runs over Cloudflare, a third-party network provider that makes no availability commitment for it. Anthropic may change or discontinue the feature at any time.

*How data handling is classified.* Two programs are listed for this feature, and tunnels are outside both. Zero data retention (ZDR) is marked "Not eligible," and HIPAA is marked "Not eligible" as well. Those statuses apply to the `/v1/tunnels` endpoint.

*Where to read about data flow.* The explanation attached to the ZDR status is that the feature is a research preview. For the data-flow boundary and subprocessor details, go to the Security model part of the MCP tunnels on Claude Platform page. One point worth knowing now: Cloudflare acts as a subprocessor for this research preview. It cannot read MCP request or response payloads, but it receives connection metadata, namely the egress IP address of the host running cloudflared (Cloudflare's tunnel connector), a cloudflared host fingerprint, connection timing and byte-volume, and the tunnel's `*.tunnel.anthropic.com` subdomain.